Tool input that lands in one piece at the end, despite unbuffered streaming being enabled for the tool, is possible behavior on Claude Opus 5.6 and Claude Sonnet 5.6 in the Claude API. On these models the input of certain tools continues to be checked, so early fragments are not guaranteed. The tools affected are those whose definition sets `strict: true` together with `eager_input_streaming: true`, the flag that otherwise turns off buffering and validation of tool input.